Cleaning up from the old Compose directory looks harmless once self-hosted Claude Managed Agents is running a new release on Docker Compose, but that directory isn't tied to a separate, retired stack. It controls the live one, exactly as the new directory does. Your database is deleted no matter which of the two you're in if you run `docker compose down -v`.